**The rust-analyzer-lsp Plugin for Claude Code**

Anthropic's GitHub repository anthropics/claude-plugins-official holds Anthropic's own plugins for Claude along with the `claude-plugins-official` marketplace for Claude Code. Its `plugins` folder contains the internal plugins that Anthropic develops and maintains, and one of these is rust-analyzer-lsp. The plugin's README describes it as a "Rust language server for Claude Code, providing code intelligence and analysis." A language server is a program that analyzes source code written in a particular programming language, and the language in this case is Rust.

The plugin's scope is set by file extension. Its list of supported extensions has a single entry, `.rs`, so the files it covers are those whose names end in `.rs`.

The installation instructions in the README concern rust-analyzer, the language server from which the plugin takes its name. Several routes are offered, but only one is marked as recommended: rustup, the tool that manages Rust toolchains and their components. With rustup, rust-analyzer is added as a component through one command:

```bash
rustup component add rust-analyzer
```

Two links are given for further reading on rust-analyzer itself. One is the project website at https://rust-analyzer.github.io/, and the other is the GitHub repository at https://github.com/rust-lang/rust-analyzer.